The text a person approves has to match the action that executes on the desktop. With the computer toolset in the Anthropic Python SDK (`computer_toolset_20260801`, beta), a tool's input may contain screen content that the model is passing along, and invisible characters could hide part of it. An approval prompt in the `confirm` callback should therefore display the tool name and the input, leaving no invisible character unescaped. Python's `json.dumps` handles this, since control characters and non-ASCII characters all come out escaped.

```py
# context is the BetaComputerConfirmContext passed to confirm
shown = json.dumps(context.input.to_dict(), indent=2)
```